Someone who wants to look for a holiday cottage in the United Kingdom from within Claude can add a plugin made for that purpose. It appears in the Claude marketplace under the line "Discover UK holiday cottages". The plugin is called Cottages, and its page is found at claude.com/marketplace/plugins/cottages.